**Our Git host's certificate comes from our own internal CA. Does that matter for self-hosted Claude Managed Agents?**

I've already put the host in the allowed list and wondered whether I'm done.

**Answer:** It matters, and you have one more step. When a Git host uses a private certificate authority (CA), you need to trust that authority as part of allowing the host in self-hosted Claude Managed Agents. The full sequence has four steps. First, list the host in `git.allowed_hostnames`, along with any pushable branches in `git.allowed_push_refs`. Second, handle the private address setup if the hostname resolves to a private address. Third, trust the private certificate authority. Last, apply the change.